A Team or Enterprise customer who wants browsing to be part of their collaboration with Claude is looking for the setup of browser use in Claude Cowork. That setup is available for both of those plans. Cowork, the product it belongs to, is where people work with Claude on long-running tasks and shared workspaces.